The `events` argument of `client.beta.sessions.events.send` is a list of dicts, and each dict's `type` says what kind of event it is. In the Python SDK for Claude Managed Agents, this one method carries a `user.message` as well as a `user.define_outcome`, while `session_id` names the target session. A kickoff uses one of those two types, never both.

```python
client.beta.sessions.events.send(
    session_id=session.id,
    events=[
        {
            "type": "user.message",
            "content": [{"type": "text", "text": "Review the auth module"}],
        }
    ],
)
```